Three platforms are covered by customer-owned storage in the Enterprise Frontier Safeguards (EFS) beta: Claude Platform, Claude Platform on AWS, and Claude Models on Google Cloud (Anthropic managed). On each of them, the feature stores data in a bucket in the customer's cloud account. The platforms do not share one rule about which data has to go there. For example, Transcripts (readable copies of prompts and responses) may go to the bucket on Claude Platform but must go to it on Claude Models on Google Cloud (Anthropic managed).